A financial blogger writes a weekly market recap with Claude's help and is tired of pasting in price tables, headlines and economic figures from half a dozen browser tabs. She wants the data to reach her assistant some other way.

The Claude marketplace has a listing for this kind of work, called viaNexus vAST. It powers AI workflows with viaNexus, a financial data marketplace that delivers prices, news, fundamentals and global macroeconomic data directly from its provider partners. Those four categories match what the blogger currently gathers by hand. The listing is at claude.com/marketplace/plugins/vianexus-vast, and it carries an "Add to Claude" button that opens in a new tab. Which datasets she can then query depends on her viaNexus subscription, because vAST limits agents to the data that a subscription authorizes.